**What's the deal with all the fields starting with `Of` in Anthropic's Go SDK? The Managed Agents params are full of them.**

That is how the Go SDK writes a union, meaning a value that can take one of several shapes. The union is a struct whose variants are `Of...` fields, and you choose a variant by assigning a pointer to it. In Claude Managed Agents code you will meet `OfAgentToolset20260401` (the toolset), `OfAuto` (permission policy, Go SDK 1.72.0+), `OfWebFetch` and `OfWebSearch` (tool configs), `OfBetaManagedAgentsAgent` (a versioned agent reference) and `OfEnabled` (async tools). For example:

```go
anthropic.BetaManagedAgentsAgentToolConfigParamsUnion{
    OfWebSearch: &anthropic.BetaManagedAgentsWebSearchToolConfigParams{Enabled: anthropic.Bool(false)},
}
```

Watch one spelling: Go SDK 2.16.0 and earlier call the agent variant `OfBetaManagedAgentsAgents`.